Tier 1 status under SEP-1730, the Model Context Protocol (MCP) SDK tiering proposal created on 2025-10-29, places three maintenance duties on an SDK's maintainers. They acknowledge and triage issues within two business days. They resolve security and critical bugs within seven days. They also keep the stable release and the SDK's versioning clearly documented. Tier 1 is the "fully supported" tier, and these terms reflect the design as accepted when SEP-1730 became Final.